**How can I see which costing method my organization uses in TRES Finance, including any exceptions for particular dates?**

The tres-cost-basis skill in the TRES Finance plugin for Claude Code reads this with the GraphQL query `getCostBasisStrategyByDate`:

```graphql
query GetCostBasisStrategyByDate {
  getCostBasisStrategyByDate {
    response {
      strategyPeriods {
        startDate
        endDate
        strategy
      }
      defaultStrategy
    }
  }
}
```

The `response` has two parts. `defaultStrategy` is the organization's default cost basis strategy, such as FIFO or LIFO. `strategyPeriods` lists the date-specific overrides, and each override carries a `startDate`, an `endDate` and the `strategy` for that range. The skill tells Claude to present both the default and any overrides clearly.